ISO/IEC 42001:2023 covers AI Management Systems, and Anthropic maintains this credential for its commercial products, such as Claude for Work and the Anthropic API. It belongs to a set of four compliance credentials that also includes ISO 27001:2022, SOC 2 Type I & Type II, and a HIPAA-ready configuration with a BAA available. The set is stated for commercial products, with Claude Free, Pro and Max addressed separately as consumer products.